A freelance translator named Kofi pays for Claude's Pro plan and has heard about an assistant that watches email and calendars and takes on work unprompted. He has an Android phone and a Mac laptop and doesn't know where to begin.

That assistant is Claude Duet, and starting takes two steps. First, get access: download the app for iOS, Android, or Mac, or go to claude.ai/duet on the web. Second, connect the tools he uses for work, since Claude Duet checks connected tools like email and calendar throughout the day. Anthropic then suggests picking one thing on his plate and asking Claude to take it on.

As of the December 10, 2026 launch, Claude Duet was available to Pro, Max, Ultra, and Team subscribers in more than 150 countries, but not in the EEA, the UK, or Switzerland, where Anthropic said it was working to add support.